An application might hold a string of notes, a PDF on disk, a link to a PDF and a previously uploaded file, and want Claude API citations from each. The notes go into the message as inline text. The local PDF goes in as base64 data, and the linked PDF goes in as a URL. The uploaded file, whether it is plain text or a PDF, stays out of the message body: the request points to it with `file_id`, the reference used for files uploaded through the Files API.